An operations manager delays security fixes for weeks because he fears a patch will break a working system. Some flaws on his list have no patch at all.

Deloitte's Continuous Threat Exposure Management (CTEM), built on Deloitte Ascend, covers both cases. Anthropic's May 21, 2026 article on its cybersecurity partners says CTEM runs discovery, validation, prioritization, and remediation as one workflow, and that this includes countermeasure design when no patch exists. On the fear of breakage, the article says Claude Opus's code reasoning and automated stability testing give teams the confidence to remediate in hours rather than days or weeks.

Adnan Amjad, partner and US Cyber leader at Deloitte, stated the aim: "CTEM built on Ascend exists to help reduce decision latency in vulnerability remediation."